Claude Code on the CLI is encrypted with a Claude Enterprise organization's customer-managed encryption key (CMEK), and that coverage includes message content. One exception depends on how it connects. When Claude Code goes through an LLM gateway or proxy, configured with a custom `ANTHROPIC_BASE_URL`, CMEK does not apply to its operational telemetry. An environment variable turns that telemetry off:

```bash
export DISABLE_TELEMETRY=1
```